Having never run a certificate authority, a developer at a board-game café expects a long procedure before Claude can reach her private table-reservation tools. It takes one command.

MCP tunnels, in research preview on Claude Platform, connect Claude to a private MCP server, and the tunnel's proxy needs a certificate signed by a CA the developer controls. The quickstart creates that CA like this on macOS or Linux:

```bash
openssl req -x509 -newkey rsa:2048 -nodes \
  -keyout data/ca.key -out data/ca.crt \
  -days 3650 -subj "/CN=mcp-tunnel-ca" \
  -addext "basicConstraints=critical,CA:TRUE" \
  -addext "keyUsage=critical,keyCertSign,cRLSign" \
  -addext "subjectKeyIdentifier=hash"
```

The result is a key in `data/ca.key` and a certificate in `data/ca.crt` that is valid for 3650 days. She needs OpenSSL 1.1.1 or later. The PowerShell version uses the same flags with backticks for line continuation.